A chess coaching site explains to players why a move was a mistake. Its developer had given Claude Haiku 4.5 a fixed allowance for reasoning on every position, a larger number for endgames and a smaller one for openings. Pointed at Claude Haiku 5.5, each of those requests comes back as an error.

That fixed allowance is manual extended thinking, set through `budget_tokens`, and Claude Haiku 5.5 rejects it. This is one of the breaking changes from Claude Haiku 4.5. The replacement is adaptive thinking, where Claude Haiku 5.5 itself determines when to think and how much. Adaptive thinking is on by default, so the site's code drops `budget_tokens` along with its table of per-position numbers. If the developer still wants to trade response quality against speed and cost, the optional `effort` parameter does that.